**I assumed only tools declared up front can be async, and that removing a tool cancels any results still owed. Is that how the Claude Messages API works?**

Neither assumption holds with mid-conversation tool changes, which are in beta. A custom tool that a `tool_addition` block defines partway through a conversation can have async calls. And after a `tool_removal` block withdraws a tool, a call to it still accepts late results, the results that you send after reporting a call as running.

Message threads add a limit. On a thread, expect a 404 error with the code `thread_not_found` for a running result or a late result for a tool that a `tool_addition` block defined. Replaying the conversation in a new create request recovers from it.